Someone running events on Blackthorn's Salesforce package may want a registration funnel, attendee status, session popularity or email performance. The same person may need ROI, pipeline/finance snapshots, donation reports, dashboards, event metrics or a CSV export. Claude can provide each of these through the reporting tools of Blackthorn Forge MCP, the MCP server Blackthorn lists in the Claude marketplace.